**Q: I'm about to write my own code to stitch together session deltas for `agent.message` previews. Does the Anthropic Java SDK already ship something for this?**

It does, as of version 2.49.0. That release of the Anthropic Java SDK, dated 2026-07-16, added a helper called a session delta accumulator for `agent.message` previews. The same version added API support for dreaming and for MCP Tunnels (MCP is the Model Context Protocol). Dreaming was extended in version 2.54.0 (2026-08-13), which added `output_behavior` to dream creation, with a choice between creating a new memory store and updating the input store in place.